A C#, PHP or TypeScript service with a SPIFFE identity can reach the Claude API by passing its token through the filesystem. First get the JWT-SVID, the signed JWT issued to the workload, from the SPIFFE Workload API client for that runtime or from `spire-agent api fetch jwt`. Next, save it to a file, much as spiffe-helper would. This is the documented route for languages outside Python and Go, and it finishes with one setting: put the file's path in `ANTHROPIC_IDENTITY_TOKEN_FILE`.